# Reference: body blocks in Zoom Team Chat chatbot messages

Chatbot messages in Zoom's Team Chat samples pair a `head` (the title) with a `body` array of typed items. Three item types appear below, as shown in the Zoom plugin's samples reference in Anthropic's knowledge-work-plugins repository.

## `attachments`

The unsplash-chatbot sample uses this type to display an image. It supplies the image URL, a resource link and an `information` object with a title and a description crediting the photographer.

```javascript
{
  "content": {
    "head": { "text": "Image Results" },
    "body": [
      {
        "type": "attachments",
        "img_url": imageData.urls.regular,
        "resource_url": imageData.links.html,
        "information": {
          "title": { "text": imageData.description },
          "description": { "text": `Photo by ${imageData.user.name}` }
        }
      }
    ]
  }
}
```

## `fields`

zoom-erp-chatbot-sample, an Enterprise Resource Planning integration, puts record data in this type. Its "Daily ERP Report" message fills `items` with `report.fields`, taken from `getERPReport()`. A `node-cron` job, `cron.schedule('0 9 * * *', ...)`, sends that report every day at 9 AM through `sendChatbotMessage(channelJid, accountId, ...)`. The "Expense Approval Required" message fills `items` with `expenseFields`.

## `actions`

This type holds buttons, each with a `text` label and a `value`. Both ERP messages place it after the `fields` block.

| Message | Button | `value` | `style` |
|---|---|---|---|
| Daily ERP Report | View Details | `view_report` | not set |
| Expense Approval Required | Approve | `approve_${expenseId}` | "Primary" |
| Expense Approval Required | Reject | `reject_${expenseId}` | "Danger" |